Having finished her plugin's commands, a mobile developer named Ada wants to add a specialist helper and asks what its definition file should contain. The standard plugin example in the plugin-structure skill (plugin-dev plugin for Claude Code, anthropics/claude-plugins-official) shows two agent files, `agents/code-reviewer.md` and `agents/test-generator.md`. Each begins with YAML frontmatter, the block between `---` lines, holding a `description` and a `capabilities` list. The test generator's reads:

```markdown
---
description: Generates comprehensive test suites from code analysis
capabilities:
  - Analyze code structure and logic flow
  - Generate unit tests for functions and methods
  - Create integration tests for modules
  - Design edge case and error condition tests
  - Suggest test fixtures and mocks
---
```

Markdown sections follow in both files: "Expertise", a process section ("Review Process" or "Generation Process") and "Integration with Skills". Ada writes her two frontmatter fields, then those sections for her own specialist.